**Obtaining old text for a rollback**

Rolling back a memory in a Claude Managed Agents memory store (beta) starts with the complete text of the earlier version, because no dedicated restore endpoint exists and that text has to be written back. Fetching one version individually supplies it: the response has the same fields as the version list, plus the whole body in `content` (`Content` for C# and Go). Past versions might be deleted after 30 days, so the wanted version must still be retained. The Python method is `memory_versions.retrieve`:

```python
version = client.beta.memory_stores.memory_versions.retrieve(
    version_id,
    memory_store_id=store.id,
)
```